# Aging Reconciling Items in Anthropic's Finance Plugin

Anthropic's knowledge-work-plugins repository on GitHub contains a finance plugin, and one of its skills covers account reconciliation: comparing general ledger (GL) balances to subledgers, bank statements or third-party data. The differences that come up in such a comparison are called reconciling items. The reconciliation skill tracks how old each one is, so that stale items needing escalation can be identified.

Age is divided into four buckets, each with a status name and an action.

| Age | Status | Action |
|---|---|---|
| 0-30 days | Current | Monitor |
| 31-60 days | Aging | Investigate |
| 61-90 days | Overdue | Escalate to a supervisor |
| 90+ days | Stale | Escalate to management |

A Current item is within the normal processing cycle, so monitoring is enough. Once an item is Aging, someone follows up on why it has not cleared. For an Overdue item, the supervisor is notified and the investigation is documented. A Stale item goes to management because a write-off or an adjustment may be needed.

To record all this, the skill supplies an aging report template with one row per reconciling item and eight columns: Item #, Description, Amount, Date Originated, Age (Days), Category, Status and Owner.

The skill assists with reconciliation workflows but does not provide financial advice, and it says that qualified financial professionals should review all reconciliations before sign-off.